A volunteer treasurer for a community food pantry assumes the hard part of grant funding is winning it. After the last award came in, the board moved on, and he now notices that nobody is tracking what the funder expects next.

The gotchas file of the grant-rfp-writer skill, from Anthropic's small-business plugin, names this failure "dropping the post-award obligations." It says a missed grant report can cost an organization its next award and sometimes claws back the current one, meaning the funder takes back money already awarded. The file calls this a more common failure than losing the bid. Its explanation is that the work feels finished at submission. The file's picture of the wrong response is short: the award is announced, people celebrate, and the file gets closed.